# How to tally assistant turns by model in a local session

This Python recipe counts which models served the assistant turns in a session that ran on a user's machine. Its input is the `data` array from the Compliance API endpoint `GET /v1/compliance/apps/sessions/local/{session_id}/messages`, which is open only to Claude Enterprise organizations and has beta coverage for some products.

**Step 1: skip user messages.** Their `model` is always `null`.

**Step 2: read `provenance` before `model`.** A `null` provenance, the common case, marks verified content captured by the Claude API, and on such an assistant turn `model` names the model that served it. When provenance is set, `model` is `null`, and `provenance.type` explains the record:

- `client_asserted`: the client supplied this assistant message as history and it matched no captured response, so its authorship is unverified.
- `synthetic_marker`: the endpoint generated the record itself.
- `content_unavailable`: the content cannot be returned, `content` is empty, the serving model is unknown, and `provenance.reason` gives the cause.

```python
from collections import Counter

def tally(messages):
    counts = Counter()
    for m in messages:
        if m["role"] != "assistant":
            continue
        p = m["provenance"]
        if p is None:
            counts[m["model"]] += 1
        else:
            counts[(p["type"], p.get("reason"))] += 1
    return counts
```

**Step 3: interpret the unavailable buckets.** A count under `client_aborted` covers turns where the client closed the connection or canceled before the response completed. This reason occurs only on assistant turns, and partial output already streamed to the client is excluded. A count under `oversize` covers single messages beyond the per-message size bound, which are still listed but have an empty `content` array.

A result might read `claude-opus-5-6: 41` and `("content_unavailable", "client_aborted"): 2`. The two aborted turns cannot be assigned to any model.